`anthropic-beta: managed-agents-2026-04-01` is the beta header sent in the example requests for Retrieve a Vault, the Claude API endpoint `GET /v1/vaults/{vault_id}` that fetches a store of agent credentials. It is paired with `anthropic-version: 2026-10-21`. The pair is the same on the direct Claude API, on Claude Platform on AWS and on Google Cloud (Anthropic managed):

```bash
-H 'anthropic-version: 2026-10-21' \
-H 'anthropic-beta: managed-agents-2026-04-01'
```